Some of what a person knows about their own work may not be visible to Claude. Suppose a business opened 3 new locations in Q3 last year and the user wants base, best and worst case scenarios that account for them. Saying so in the prompt tells Claude what kind of output to build and passes along expert knowledge it could otherwise miss. Adding nuances like this is part of writing a good prompt for Claude Cowork.